Organization settings > Roles is the place in Claude where an organization on an Enterprise plan edits its custom roles. Those roles include admin permissions for specific administrative areas, such as billing or privacy, and the same location is where those permissions are edited. This is how a member can be given access to such an area without being made an Owner.